**Q: Can I just call `POST /v1/user_profiles` on the Claude API whenever a customer shows up, and count on getting the same ID back?**

Don't rely on that, because the call isn't idempotent. `POST /v1/user_profiles` registers an end customer for request attribution and returns an ID that starts with `uprof_`. Make the call a single time per customer, and save the ID on your own customer record. With the Python SDK:

```python
profile = client.user_profiles.create(
    name="Example Corp",
    access_type="passthrough",
    external_user_details={"reference_id": "cust-123"},
)
# Save profile.id on your record for cust-123
```

On later requests, read the saved ID from your record and skip the create call. Here `access_type="passthrough"` marks a customer that buys API access from you.